Three organization-level routes, `/v1/organizations/*`, `/v1/compliance/*` and `/v1/user_profiles`, can be called without a workspace id on Claude Models on Google Cloud (Anthropic managed). Every other route needs one as long as the TypeScript `AnthropicGoogleCloud` client from `@anthropic-ai/google-cloud-sdk` derives its own base URL. The id has the form `wrkspc_...` and is supplied through `ANTHROPIC_GOOGLE_CLOUD_WORKSPACE_ID` or the `workspaceId` option.

```bash
export ANTHROPIC_GOOGLE_CLOUD_WORKSPACE_ID=wrkspc_...
```